**`Ctrl+J` keeps adding a line after it was unbound in Claude Code for VS Code**

You added `"ctrl+j": null` to the `Chat` entry of `~/.claude/keybindings.json` and ran **Developer: Reload Window**, yet the prompt box of the Claude Code VS Code extension still breaks the line on `Ctrl+J`. The next place to check is the extension's log, which **Claude Code: Show Logs** opens. If it contains `Ctrl+J in the chat input still inserts a newline`, that message states the problem, and you need to fix it. The unbinding works only on extension version 2.1.309 or later.